**Diff line and word tokens in Claude Code themes**

`diffAdded` and `diffRemoved` set the background of added lines and removed lines when Claude Code shows file edits and reviews. `diffAddedWord` sets the word-level highlight within an added line, and `diffRemovedWord` does the same within a removed line. All four are custom theme tokens, placed in the `overrides` object of a JSON file in `~/.claude/themes/`:

```json
{
  "base": "dark",
  "overrides": {
    "diffAdded": "#14532d",
    "diffRemoved": "#7f1d1d",
    "diffAddedWord": "#16a34a",
    "diffRemovedWord": "#dc2626"
  }
}
```